**We removed auth from our MCP servers after putting them behind a tunnel. Mistake?**

Our reasoning on Claude Enterprise was that the proxy is now the gatekeeper.

**Answer:** Yes, put it back. The MCP tunnel's proxy doesn't check who is calling it, and the tunnel doesn't authenticate to your MCP servers. Any process able to reach the proxy can reach the servers behind it, and that includes processes inside your own network.

Require OAuth on every MCP server, following the MCP authorization specification (https://modelcontextprotocol.io/specification/2025-11-25/basic/authorization). While you're restoring it, check whether your setup also needs OAuth sign-in configured through the tunnel.